`skill_name_taken` is an `error_code` that the Update Plugin endpoint of the Claude Enterprise Plugins API returns with HTTP 409. It applies when the Plugin is in the organization's library marketplace and the request names a version other than the one currently served. The version is refused if it would add a skill with the name of an organization skill that the Plugins API does not list. The response gives the conflicting name in `details.skill_name`.